Wen, a backend developer at a publishing group, wrote a small notifier that posts a message whenever someone works on the company's email domains in Claude. It prints the domain name correctly for most events, but it crashes on the event produced when an administrator first starts proving ownership of a domain.

The event in question is `org_domain_add_initiated` (object `OrgDomainAddInitiated`) in the Claude Compliance API activity feed, `GET /v1/compliance/activities`. It records that organization domain verification was initiated. Its schema has no `domain` field, unlike `org_domain_verified` and `org_domain_removed`, which both define one. It offers only `type`, `actor`, `id`, `created_at`, `organization_id` and `organization_uuid`.

The fix is to branch on `type`. For `org_domain_add_initiated`, Wen's message reports who started verification, using `actor`. For the other two types it reads `domain`, while allowing for a missing or null value, because the field is optional and nullable there.